Last Friday, Hiroshi rebuilt the image for the machines that run his company's Claude Code cloud sessions and rolled it out straight away. On Monday, developers found that their tasks failed. As the release engineer, he now starts a task by hand after each rebuild, and he wants his pipeline to do the check.

Claude Code self-hosted environments can be tested end to end with a CI smoke test that verifies a runner image before the image is promoted. A runner is the program on the organization's hosts that claims a queued session, clones the repository, and starts a Claude Code process, so developers' sessions depend on its image. Hiroshi places the smoke test ahead of the promotion step in CI and promotes an image only after it passes.

The self-hosted environments feature is in public beta on Team and Enterprise plans and is off by default.